**Signing users in to inference through an organization's OpenID Connect provider**

An organization running a third-party (3P) deployment of Claude Desktop can have each user's own identity-provider token sent as the Bearer credential on all inference requests. Sign-in goes through the organization's OpenID Connect provider, in the system browser unless the OS Microsoft Entra broker is chosen. This works on the gateway and Bedrock providers and arrived in v2.7032.0 on 2026-09-22. Administrators configure the shared `inferenceIdpOidc` and `inferenceIdpAuthFlow` keys, add `inferenceBedrockBaseUrl` and `inferenceModels` on Bedrock, and select the mode with `inferenceCredentialKind: "external-idp"`.